The signature on an endpoint detection and response (EDR) sensor package for the local Claude Cowork virtual machine covers the package file only. Updates that the sensor downloads later aren't covered by it. The EDR vendor maintains the package, and signatures expire within two years, so admins need to deploy a re-signed package from their vendor. Running a sensor in Cowork on Claude Desktop is in beta for Team and Enterprise plans.